**Setting the new chart before or after the checks**

A parking-garage operator is moving its Claude Enterprise MCP tunnel to a new release through Argo CD. To save time, the developer wants to point the Application at the new Helm chart now and run the verification afterwards.

The order is the other way round: begin with the Upgrade to a new release procedure, and set the chart only after that upgrade's checks pass. How the chart is set depends on the Argo CD version:

| Argo CD version | What to do |
|---|---|
| 3.1 or later | Put the chart's digest in `targetRevision`. |
| Earlier versions | Copy the verified chart to a registry that you control and that has immutable tags, then set its exact version. |

With the Application edited, start a manual sync and watch it with `kubectl -n mcp-tunnel rollout status deployment/mcp-tunnel`.